**Someone changed an attestation in our claude.ai Organization settings. Does the Compliance API record that anywhere?**

Yes, for Claude Enterprise organizations. On November 5, 2026, the Compliance API added Security posture data in beta, with two parts. The Activity Feed began recording changes to attestations on the **Security posture** page in claude.ai **Organization settings**, so that's where to look for a change like yours. A new endpoint returned the organization's current Security posture results:

```
GET /v1/compliance/organizations/{organization_id}/security_posture
```

Use the Activity Feed for the record of attestation changes and the endpoint for where things stand now. The Security posture data was released as a beta for Claude Enterprise organizations.